**We found injected instructions in a tool result, deleted them from the stored Claude conversation, and now get a thinking-block 400. `"drop_block"` wipes the old reasoning, right?**

It doesn't wipe anything you store. Setting `thinking.block_binding.prefix_mismatch_behavior` to `"drop_block"` makes the Claude API discard invalid thinking for that request, but the blocks remain in your saved history. After removing injected text, a secret or personal data, delete the invalid thinking yourself: the block the "bound to a different conversation" error names, plus every `thinking` and `redacted_thinking` block after it. If the history contains `role: "system"` messages or consecutive same-role messages, delete all of them. Manual removal is also the way out anywhere you can't send the setting, which needs the `thinking-binding-controls-2026-08-01` beta header.